AI Notetaker is the meeting feature of monday, an AI workspace available in the Claude Marketplace. According to monday's listing, it turns every meeting into notes and action items. Those outputs are meant for two audiences, since both the team and monday's agents can act on them. The listing's heading for the feature is "Turn meetings into action."